Elena looks after a fleet of agency Macs where some machines run a recent Claude Desktop release and others an older one. She wants a single profile that holds all of them on Claude for Government, and she wonders whether a newer key replaces the older one.

Her macOS profile should carry both. The `deploymentMode` key, set to `3p`, keeps Claude Desktop on Claude for Government and is required on version 4.16336.0 or later. Earlier versions read `disableDeploymentModeChooser`, the key that hides the claude.ai sign-in option.

```xml
<key>disableDeploymentModeChooser</key>
<string>true</string>
<key>deploymentMode</key>
<string>3p</string>
```

The same pair belongs in a Windows profile. Linux differs: `"deploymentMode": "3p"` goes into the managed settings file only once the device runs 4.16336.0 or later, since earlier versions treat a key they don't recognize there as an error.